**I ran the command to fetch the Claude Desktop signing key and got no output at all. Did it fail?**

Silence means the download succeeded. While setting up Anthropic's apt repository for the Claude desktop app on Linux (beta), you fetch the signing key like this:

```bash
sudo curl -fsSLo /usr/share/keyrings/claude-desktop-archive-keyring.asc https://downloads.claude.ai/claude-desktop/key.asc
```

The command prints nothing when it works and a `curl:` error when it doesn't. Confirm that the key downloaded and belongs to Anthropic before you continue, because a bad key shows up only later: if it is missing or wrong, `apt update` fails with `NO_PUBKEY BAA929FF1A7ECACE`.